# Test plan for a fallback credit retry loop (Anthropic Python SDK)

This plan covers code that handles Claude refusals with fallback credit, the beta (header `fallback-credit-2026-07-01`) in which a retry on another model carries the refusal's credit token. The code under test builds `attempts`, a list of `(messages, token)` pairs, and walks through it:

```python
for index, (retry_messages, retry_token) in enumerate(attempts, start=1):
    try:
        response = send("claude-opus-4-8", retry_messages, retry_token)
        break
    except anthropic.BadRequestError:
        if index == len(attempts):
            raise
```

Here `send` wraps `client.beta.messages.create` and always uses `max_tokens=1024`, top-level `cache_control={"type": "ephemeral"}` and the beta header. As in Anthropic's example, the first request goes to `claude-opus-5-5`.

| Case | Expected result |
|---|---|
| Token present, `fallback_has_prefill_claim` is `false` | No continuation attempt; the list starts with the original messages plus the token. |
| Token present, flag absent (some cloud platforms can omit it) | The continuation attempt is included and comes first. |
| First attempt succeeds | The loop breaks and sends nothing more. |
| 400 on an attempt that is not the last | `anthropic.BadRequestError` is caught and the next pair is sent. |
| 400 on the last attempt | The exception is re-raised to the caller. |
| 529 saying redemption is temporarily unavailable | No step down; the token is kept and the SDK retries. |
| Refused content has a `server_tool_use` or `mcp_tool_use` block | No `(messages, None)` pair, since it would run the tools again. |
| Same as above, and every token attempt returns 400 | The error reaches application code, which can show the cost or ask before rerunning the tools. |

The 529 case guards against widening the `except` clause: only a 400 error should advance the loop.